# How to Take a Local MCP Server from Prototype to Something Shippable

These steps follow `build-mcp-server`, a skill in Anthropic's mcp-server-dev plugin for building Model Context Protocol (MCP) servers.

1. **Confirm that the server must be local.** The qualifying cases are reading local files, driving a desktop app, talking to localhost services and needing OS-level access. Otherwise, the skill recommends a remote streamable-HTTP server.

2. **Pick a framework.** With no existing preference, take the default, the official TypeScript SDK (`@modelcontextprotocol/sdk`). The skill says it has the best spec coverage and receives new features first.

3. **Settle all four decisions.** Scaffolding in Phase 5 waits until the deployment model, tool pattern, framework and auth are fixed.

4. **Prototype over stdio if that helps.** A script launched with `npx` or `uvx` is fine for a personal tool or prototype. Claude is instructed to scaffold this simplest case inline and to flag the upgrade path to MCPB.

5. **Avoid distributing the prototype.** The skill does not recommend local stdio for distribution and treats it only as a stepping stone. Each user needs the right runtime, you have no way to push updates, and the sole distribution channel is Claude Code plugins.

6. **Move to MCPB.** An MCPB bundle packages the local server with its runtime, so installation does not require Node or Python on the user's machine. The skill describes it as the sanctioned way to ship local servers.

7. **Hand off.** `build-mcp-server` does not scaffold MCPB inline, as it does for remote HTTP servers without UI. Claude summarizes the decisions and loads `build-mcpb`, restating the design brief in one paragraph so that the questions are not asked twice.